**Where Docker Compose settings come from during a rollback**

A rollback of self-hosted Claude Managed Agents on Docker Compose involves two directories, one for each release, plus the operator's terminal. Each holds settings that affect the result.

The `.env` files control idle cleanup, which removes a session's `/workspace` files once the session has sat idle for a set period. After any restore, and on 0.17.x or earlier, cleanup can remove files that someone still needs. An operator who plans a redeploy can't rule out a restore, so cleanup is turned off for every rollback. Either release may be the one that starts, so both files change. The operator notes the value of `CMA_SANDBOX_WORKSPACE_KEEP` in the new `.env` and then writes this line in both:

```bash
CMA_SANDBOX_WORKSPACE_KEEP=0
```

A missing line doesn't mean that cleanup is off. The default limit is 7 days, so the line is added wherever it's absent. A release without idle cleanup accepts it safely. Kubernetes has a different rule: `dispatcher.retentionDays` becomes `0` in each old and new sandbox values file that sets it.

The terminal determines which files and which project Compose uses. A stack with extra Compose files lists every one in `COMPOSE_FILE`, and the list has to include `docker-compose.yml` and any `docker-compose.override.yml`. A stack with one extra egress file uses this:

```bash
export COMPOSE_FILE=docker-compose.yml:docker-compose.egress.yml
```

When the stack runs under a custom project name, that name is exported as `COMPOSE_PROJECT_NAME`.